**Q: I'm defining types for the `message_delta` payload in a hand-rolled Claude API streaming client. Are `stop_reason` and `usage` siblings?**

They sit at different levels. In the Claude API's raw Server-Sent Events stream, `message_delta` nests `stop_reason` inside the `delta` object, while `usage` is at the top level of the event, next to `delta` and `type`:

```
event: message_delta
data: {"type":"message_delta","delta":{"stop_reason":"end_turn"},"usage":{"output_tokens":12}}
```

After parsing that `data:` line, the path `delta.stop_reason` gives `"end_turn"` and the path `usage.output_tokens` gives `12`. Model the payload with three top-level keys: `type`, `delta` and `usage`. A type that places `stop_reason` at the top level, or `usage` under `delta`, doesn't match this shape.